Usage and cost analytics (beta), served at `GET /v1/organizations/analytics/usage` and `GET /v1/organizations/analytics/cost`, is offered on both Claude Platform on AWS and Claude Models on Google Cloud (Anthropic managed). The Admin API's legacy reports are where the two platforms differ. AWS has neither the legacy usage report nor the legacy cost report. Google Cloud has the legacy usage report, `GET /v1/organizations/usage_report/messages`, and lacks the legacy cost report.